**Q: I've configured plenty of proxies, so I wrote my MCP tunnel routes as a YAML list of objects. That's the expected shape for several servers, isn't it?**

Not for Anthropic's mcp-proxy. Its `routes` key is a flat map in which each key is a subdomain and each value is the upstream URL of the MCP server it forwards to. A list is the wrong shape, and the proxy exits with `cannot unmarshal !!seq into map[string]string` when given one.

Multiple servers are still supported: add one map entry per route. Using the examples from the `/create-docker-mcp-tunnel` command in the mcp-tunnels plugin, a config with two routes reads:

```yaml
routes:
  echo: http://hello-mcp:9000
  wiki: http://wiki-mcp.internal:8080
```